An outcome in Claude Managed Agents, a beta feature, is a statement given to a session about the result it should produce and the way that result's quality is measured. Once a session has an outcome, the agent treats it as a target. It evaluates its own work, revises, and repeats that loop until the outcome is met.